**Claude Platform on AWS: how do I manage OpenTelemetry destinations by API? Auth, host, limits?**

Sign each Admin API request with your AWS credentials and send it to the regional host, substituting your Region:

```
https://aws-external-anthropic.{region}.api.aws
```

Permission comes from AWS: your IAM policy decides who may manage telemetry destinations, which are the saved OTLP endpoints and credentials that the API delivers spans to.

One limit affects how you choose workspaces. An Admin API request on Claude Platform on AWS can include only workspaces that belong to your AWS account and sit in the Region that the request is sent to. A workspace from another Region or another account can't be part of that request.